**Telling Anthropic which EFS customer a Claude API request belongs to**

*Our first customer just got approved for Enterprise Frontier Safeguards. How do I tag their API calls?*

Put the customer's user profile ID in the `anthropic-user-profile-id` header, and do so on every request you make for them. The user profile is the record for that customer that Anthropic approves for Enterprise Frontier Safeguards (EFS). The header is only half of the job: each request also has to travel through the workspace that fits the customer, for example the workspace with EFS on when you hold their bucket, or their linked workspace when they hold it themselves. Because this is your first EFS customer, verify the setup before any real requests go out.